A small video studio has no IT department, so an editor is resetting the assistant on a colleague's iMac herself. She has removed the app's data directory and the files folder in the home directory, and she wants to know whether anything is left under the Library folder.

With Claude Desktop on third-party (3P) on macOS, a full reset includes two more locations beyond the application-data directory and `~/Claude/`:

- `~/Library/Caches/claude-hostloop-plugins/`, which holds copies of plugins
- `~/Library/Logs/Claude-3p/`, which holds the logs

She should delete the plugin cache folder and the logs as well. Even then, macOS keeps one more thing: her colleague's sign-ins to plugin servers made outside **Code** stay in the login keychain after the application-data directory is deleted. If the colleague didn't disconnect each server first, those sign-ins can be revoked at the server's authorization server.